**Q: My Claude Code plugin ships its own MCP server binary. How should I write the path to it so the config stays portable?**

Use `${CLAUDE_PLUGIN_ROOT}`, which expands to the plugin directory. All Model Context Protocol (MCP) configurations in Claude Code plugins support environment variable substitution, so the variable can go directly into the `command` value:

```json
{
  "command": "${CLAUDE_PLUGIN_ROOT}/servers/my-server"
}
```

The mcp-integration skill in Anthropic's plugin-dev toolkit says to always use this variable for portability. Its examples also place it in `args`, as in `"args": ["--config", "${CLAUDE_PLUGIN_ROOT}/config.json"]`, to point at a configuration file inside the plugin.